Zanele launched Claude Code in her web frontend's folder, but the bug she is chasing involves a shared library that sits in a neighbouring directory. She has been copying library files into the frontend project so that Claude can see them, then deleting the copies afterwards.

The `/add-dir` command in Claude Code makes the copying unnecessary. It grants Claude file access to an additional directory, so Zanele can give it the shared library in its real location.

The grant applies to the current session. A session is one run of `claude` in a directory, from launch to exit, so the access from `/add-dir` covers the run she is in now.